**Python SDK: calling `cost.list` with a `claude_apps` tag grouping**

`client.beta.organization.analytics.cost.list` returns Usage and Cost Analytics API cost rows. The call below covers December 2026 and groups by `cost_code` across projects, chats and sessions, a beta report for eligible Claude Enterprise organizations. `ANTHROPIC_API_KEY` must hold an Analytics API key, and `row.cost.amount` is in cents.

```python
import anthropic

client = anthropic.Anthropic()

rows = client.beta.organization.analytics.cost.list(
    starting_at="2026-12-01T00:00:00Z",
    ending_at="2027-01-01T00:00:00Z",
    group_by=["tags.claude_apps[cost_code]"],
    limit=1000,
)

for row in rows:
    value = (row.group.tags or {}).get("claude_apps", {}).get("cost_code")
    print(value, row.cost.amount, "cents")
```